The lifetime calculation in Workload Identity Federation includes a bound tied to the upstream identity. An Anthropic access token minted for the Claude API lasts at most twice the remaining lifetime of the identity provider JWT that was presented, with a floor of 60 seconds. This stops the Anthropic token from outliving the identity it was derived from by more than a small margin. The rule's `token_lifetime_seconds` is the other bound, and the lesser of the two applies.